A graduate student named Yuki is adding a note to her literature review about the help she got from software. Her draft says "an AI assistant supported this work." In fact she used Claude for synthesizing papers and a second AI tool for tidying the formatting.

Her note is an AI diligence statement, a disclosure of AI's role in the work together with her commitment to the final output. One of its five elements is which AI tool was used, and it calls for identifying the model or platform. "Claude" is more informative to a reader than "an AI assistant." When several tools were involved, the statement should say so.

Yuki's revision therefore names both: she writes that she used Claude for research synthesis, and she gives the name of the second tool along with the formatting work it handled.